**Connectors in Claude Cowork**

Connectors let Claude Cowork work directly with your systems, which makes Cowork more powerful. You set them up by navigating to **Customize → Connectors** in Cowork. Permissions and access stay under your control. PagerDuty, Slack and GitHub are examples of connectors, and they are the ones used when Cowork writes an on-call handoff brief.